Suppose your application must receive a report that Claude generates with the code execution tool on the Claude API. Claude knows from the tool description that copying a file into `$OUTPUT_DIR` shares it, yet the result's `content` list, where captured file IDs appear, is not passed to Claude. The confirmation has to come from command output. Ask for a single Bash command that builds the file, copies it and lists the directory:

```bash
python /tmp/make_report.py && cp /tmp/report.pdf "$OUTPUT_DIR/" && ls "$OUTPUT_DIR"
```

Seeing `report.pdf` in the output of `ls "$OUTPUT_DIR"` confirms that the file was captured.